**Claude apps gateway messages in Claude Code 2.1.319**

The Claude apps gateway's spend limit error was reworded in Claude Code 2.1.319. In that version it reads like "spend limit reached · resets Dec 1", and it is followed by `admin.blocked_message` if one is set. The release also improved the gateway's warnings about a failed upstream call, each of which names the upstream and not only its provider.